**`offline_access` replaces a linked customer's connection**

`offline_access`, added to the `billing:attribution` scope, requests a refresh token in Linked billing (Claude Platform OAuth, beta) and needs **Offline access** turned on for the app. It has a side effect for customers who have linked before. A connection is the link between a customer's Claude organization and one of your user profiles. Adding `offline_access` for an already linked customer doesn't extend that connection. A new connection is made, and it takes the place of the earlier one.